**Q: I'm poking around Anthropic's knowledge-work-plugins repo on GitHub. Does the Zoom plugin have a list of Zoom Phone endpoints anywhere, and how much does it cover for things like IVR or outbound calling?**

A: It does. The Zoom plugin lives at `partner-built/zoom-plugin`, and its Zoom Phone API reference is `skills/rest-api/references/phone.md`. The file is an endpoint inventory that mirrors the official Zoom API Hub OpenAPI document for Phone, with every path sitting under the base URL `https://api.zoom.us/v2`. Endpoints are grouped by tag. Four of those tags are IVR with 2 operations, Line Keys with 3, Monitoring Groups with 9 and Outbound Calling with 24. Scope names are defined per operation, so the file says to check the API Hub operation page for exact scopes before implementing.